An attorney once watched an adjuster dismiss her demand letter because page 4 and page 19 gave different treatment dates. She asks how an AI drafting tool avoids contradicting itself. In the pipeline behind EvenUp's AI Drafts, the facts are fixed before any writing happens. Every document is first sorted by type, such as a billing statement, a clinical note or an intake form, so the system asks each page only what it can actually answer. Each fact keeps a citation to its source page, duplicates are merged, and the whole record is settled once before drafting starts. Anthropic's case study gives the reason: nothing downstream would catch two parts of the system disagreeing about the same fact, and one contradiction is enough for an adjuster to discount the entire demand.